After months on a busy project, a backend engineer named Dmitri lists the branches on his laptop and finds dozens of them. Many were merged and deleted on the shared server long ago, but their local copies are still sitting there, cluttering the list.

The Commit Commands plugin from the Claude marketplace has a command aimed at exactly these leftovers:

```
/clean_gone
```

Running it removes local branches that have been deleted from the remote repository, the copy of the project that the team shares. The test is whether the branch has been deleted on the remote, so it targets the stale copies Dmitri was scrolling past. The name is written with an underscore, unlike the plugin's `/commit-push-pr`, which uses hyphens.